**Adding a product family to the cart in the commerce-agents shopping agent**

A product family goes into the cart as one of its variants in the shopping agent from anthropics/commerce-agents, Anthropic's repository of commerce agents built on Claude. That rule is called the options hold. It is kept with three other controls, namely the quantity caps, cart provenance, and a write lock that applies per session. All four are in `gates.py`, within the `shopping_agent` package at `shopping-agent/core`.